Only 20% of respondents named an unclear return on investment or business case as a challenge, encountered or anticipated, in deploying AI agents. Larger shares pointed to a lack of internal expertise or skills (35%), employee resistance or training needs (39%) and security or compliance concerns (40%). All four ranked beneath integration with existing systems, cost of implementation, and data access or quality in the survey totals of the 2026 State of AI Agents Report, a claude.com guide.